**I've installed plenty of plugins and I like to know what each piece is for. In Pagespool's Website SEO Audit plugin for Claude, what is `website-seo-audit`, and when is it meant to be used?**

`website-seo-audit` is one of the items included in the plugin, alongside "Pagespool for SiteOne Crawler". Its description in the Claude marketplace says that it produces an "SEO audit of a website, with new titles and meta descriptions to paste in." SEO is search engine optimization, and a meta description is a page's short summary text.

The description also says when to use it. The cases include somebody asking what is wrong with their site's SEO, why the site doesn't show up or rank on Google, or how to improve it. A question such as "Why doesn't my site rank on Google?" fits that description.